**Forum thread: "My coding assistant can't run `ant beta:sessions connect`"**

> I have a coding agent running shell commands on my laptop. It created a Claude Managed Agents session with the `ant` CLI, and I'd like to watch it. The agent's shell has no interactive terminal. What are my options?

**Accepted answer**

The default view of the beta command `ant beta:sessions connect` draws in your terminal, so it requires an interactive one. There is a single exception, the `--web` flag:

```sh
ant beta:sessions connect sesn_011CZkZAtmR3yMPDzynEDxu7 --web --no-browser
```

This starts a local server on `127.0.0.1` that serves the Console's session viewer, and it prints a URL. Drop `--no-browser` if you want `ant` to launch the browser for you.

Open the URL promptly. It can be used one time, and it expires after two minutes. Once the tab has loaded you can refresh it freely, but you can't reuse the link somewhere else. Run the command again to get a new one. The server does not exit by itself either: it runs until Ctrl+C, so the process has to stay up while you watch.

You don't give the page an API key. The browser exchanges data only with the `ant` process on your machine, `ant` performs the API calls, and the credentials remain in the CLI.

If it's the coding agent that needs to read from and write to the session, `connect` is the wrong tool. Scripted use goes through `ant beta:sessions:events stream` to receive events and `ant beta:sessions:events send` to post them. Have it open the stream first, because the stream carries only events emitted after it opens.